**Two of my workers picked up the same chat at the same moment. One succeeded and the other got a 400 about something being "in flight". Must I rebuild the conversation?**

Not necessarily. That error is `thread_continue_in_flight`, from the message threads beta on the Messages API (header `message-threads-2026-08-12`), in which the server stores the conversation and each continue request names the previous response `id`. It tells you that another continue request is still running.

The second worker can wait for the other request to finish and then continue from that request's response `id`, passing it as `previous_message_id`. If waiting isn't practical, or the other response will never reach you, replay instead: send the full conversation with `system` and `tools` in a new request with `"thread": {"type": "create"}`.